**Detecting a sign-in whose credentials weren't saved**

A claude.ai sign-in started from a Claude Code terminal session can finish while the new credentials fail to reach credential storage. From v2.1.288, a `Notification` hook can tell this outcome apart from a normal one. An ordinary completed authentication is reported under the type `auth_success`; the unsaved case replaces that notification, so a hook matching only `auth_success` won't run for it. Match `auth_storage_failure` to catch it.